Priyanka runs a small newsletter about personal finance, and readers keep asking her what various digital tokens are worth right now. She drafts her issues with Claude and would like current market figures available there as well.

The Crypto.com listing in the Claude marketplace fits this need. Its summary line reads "Real time prices, orders, charts, and more for crypto", and its description says it supplies real-time price quotes, order books, conversions, candlestick charts and more for cryptocurrency tokens from Crypto.com. An order book is the list of open buy and sell orders for a token, and a candlestick chart shows how a price moved over successive time intervals.

To set it up, Priyanka opens claude.com/marketplace/plugins/crypto-com and selects the "Add to Claude" link, which opens in a new tab.